An engineer on an inventory chatbot switched on automatic removal of old tool results, reran her tests, and saw the same cost as before. She suspects a bug, but the likely cause is a threshold.

The feature is context editing on the Claude API (beta, enabled with `betas=["context-management-2025-06-27"]`). Its `clear_tool_uses_20250919` edit has a trigger that defaults to 100K tokens:

```python
context_management={"edits": [{"type": "clear_tool_uses_20250919"}]}
```

An agent loop that peaks far below 100K tokens never fires the edit, so no request changes. The Claude Cookbook notebook "Cost Optimization on the Claude API" (August 9, 2026) met this case in Python: its claims-adjudication loop peaks at about 15K tokens, and the edit left every request as it was. She should compare her loop's peak context size with the 100K default before expecting savings.